The first step of the exam-forecast skill in the claude-for-legal law-student plugin is loading the plugin's configuration file:

```
~/.claude/plugins/config/claude-for-legal/law-student/CLAUDE.md
```

From this file the skill gets the class, the professor, the exam format and the syllabus, if a syllabus has been captured. It then takes in the past exams the user provides, which may arrive as PDFs, pasted text or file paths. A syllabus for the current class is an optional further input, used to see what has been covered to date.